The engineering lead at a museum audio-guide company is writing a twelve-month roadmap in January 2027. She once had to swap out a dependency mid-season, so before building the script-drafting tool on a Claude model she wants to know how new it is and how long she can count on it.

The availability details for Claude Opus 5.6 (`claude-opus-5-6`) answer both questions. Anthropic released the model on December 21, 2026, and its status is Active (latest). Retirement will come not sooner than December 21, 2027. That date is a lower bound: it is the earliest point at which Claude Opus 5.6 can be retired, one year after release, and not a scheduled shutdown. For her roadmap, she can plan on the model through December 21, 2027 and pencil in a status review ahead of that date.